Consider a job that fires on a fixed timetable, say hourly, on workers designed to be stateless, feeding a destination where a replayed or overlapping time range is acceptable. Of the two ways to consume the Compliance API Activity Feed on Claude Platform, such a job fits window polling, which bounds each request by creation time. The alternative, cursor-driven incremental reads, needs a durable place to keep a cursor between runs.